Amazon S3 and Google Cloud Storage are both supported as customer-owned storage for Enterprise Frontier Safeguards (EFS, in beta) on Claude Platform. Customer-owned storage means a bucket in your own cloud account. The sequence is the same for either one: create the bucket, its key, and its roles first, and then connect them in the Claude Console.